Bash commands and file operations are the two capabilities that come with the Claude API's code execution tool. The first lets Claude run shell commands for system operations. The second lets it create, view and edit files directly, which includes writing code. Both are supplied automatically once the tool is in the request. Claude first evaluates whether code execution would help answer the question, and a single request can involve any combination of the two.